**Q: What can I actually edit on an organization webhook endpoint in the Claude API, and which fields are mandatory?**

The body of `POST /v1/organizations/webhooks/{webhook_endpoint_id}` takes five parameters, and none is mandatory:

- `description`: notes about the endpoint.
- `enabled_events`: the event types to deliver. It replaces the whole set, and an empty list changes nothing.
- `name`: a short label.
- `state`: `"disabled"` or `"enabled"`. Events that occur while the endpoint is disabled are never delivered.
- `url`: the HTTPS address that receives deliveries.

Whatever you omit stays as it was. The operation is in beta and needs the header `anthropic-beta: webhooks-2026-10-07`. Anthropic must have enabled it for your organization, and it isn't available where HIPAA readiness is enabled.